A missing entry on the Programs page of the Claude Console (platform.claude.com/settings/programs) means the organization has to apply before doing anything else. Anthropic then confirms eligibility, after which someone with the Organization Admin role returns to the same page to accept the terms. The last step is to work through the setup guide for the platform in use. The entry to look for reads Enterprise Frontier Safeguards, the beta Zero Data Retention offering also known as EFS, and this sequence obtains it for the organization's own use.